**Axis labels that vanish from a large dashboard capture**

The small labels on a 3840x2160 px dashboard capture may be harder for Claude Haiku 4.5 to read after the image is downsized to 1456x819 px, and saving it as a heavily compressed JPEG can degrade them too. A developer can crop or pre-resize the capture before calling the Claude API. Cutting away the chart's legend just to make the labels bigger would be a mistake, as it discards key context. These points make up the text and resizing advice in Claude vision's image quality guidance.